**A session that keeps going while a mod stays silent**

Suppose a Claude Code session works normally, but the mod you expected to change something has no visible effect. That silence doesn't prove the mod loaded correctly. Claude Code's response to a failed mod module or a failed hook is to skip it and continue the session. An apparently idle mod may therefore be a broken one, and the next step is to check the files Claude Code read and find the line where it reported the skip.